**The `default` and `slack_default` sources**

`default` and `slack_default` are nested attributes under `sources.instructions` and `sources.model` in `anthropic_beta_claude_tag_slack_workspace`, the resource for a connected Slack workspace in the Anthropic Terraform provider (public beta). Their schemas list no nested attributes:

```text
sources.instructions.default
sources.instructions.slack_default
sources.model.default
sources.model.slack_default
```

The other four sources under those entries differ. `slack_channel`, `slack_parent_channel`, `slack_grid_channel` and `slack_workspace` each carry identifiers.